**Which MCP server names does Claude Opus 5.6 accept?**

*I'm new to the MCP connector and named my server `localhost:8080`. Opus 5.5 took it, but 5.6 gives me a 400. Are there naming rules?*

The colon is the cause. With the MCP connector, Claude Opus 5.6 returns a 400 error for some server names that Claude Opus 5.5 accepts, and `localhost:8080` fails because it contains a colon.

Short names made of ASCII letters, digits, hyphens, and underscores need no change, so something like `local-dev_8080` fits the safe pattern. For any name outside that pattern, test it against Claude Opus 5.6 and rename the server if the API rejects it.